**Q: Code review question: a colleague counts our Claude API keys by summing per-workspace results from the Admin API. Will that total be complete?**

No, not if any key is scoped to the organization, meaning it can work in several workspaces. `client.organization.api_keys.list` never returns such a key under a `workspace_id` filter, whichever ID you pass. Adding the default workspace to the loop doesn't close the gap, since filtering by its ID returns only keys scoped to the default workspace.

Ask your colleague to replace the loop with one unfiltered call in the Python SDK:

```python
client = anthropic.Anthropic()

for api_key in client.organization.api_keys.list(limit=10):
    print(f"{api_key.id}: {api_key.name} ({api_key.status})")
```

Without `workspace_id`, the list includes every Developer API key that the calling credential can list. Each key's `scope` field then shows whether it's limited to one workspace.